Customers voice opinions in payment disputes, support tickets and email as well as on review sites. A reputation report can therefore pull PayPal disputes, HubSpot tickets and Gmail threads alongside a Google reviews export and Yelp reviews read from the web, and show how many items came from each. A tool that the business has not linked, such as Shopify orders, is kept on the list and marked "not connected." Anthropic's review-reputation skill, in the small-business plugin, does this in its Okonkwo Mechanical example report.